**Keeping a client's event type registry current in MCP**

A Model Context Protocol (MCP) client that uses the Events extension (SEP-3415, Final, created 2026-10-05) keeps a registry of the event types it can subscribe to, and that registry goes stale when the server's offering changes at runtime. The recommended fix, at SHOULD level, is to fetch the types afresh with another `events/list` request. Anyone who has handled `notifications/tools/list_changed` or `notifications/resources/list_changed` will recognize the pattern. For event types, the signal that prompts the refresh is `notifications/events/list_changed`.